**Decision guide: Can view, Can manage or Owner access for the Security posture page**

Custom roles in claude.ai are configured on the **Roles settings** page (https://claude.ai/admin-settings/roles) under **Organization settings**, which is also where they are assigned to groups. On a role's **Admin permissions** tab, two rows matter for the Security posture page: **Owner access**, and **Security posture** where that row exists. The second row offers **Can view** and **Can manage**.

**The member only needs to read.** Pick **Can view**. Attesting, clearing attestations and switching the page off or on all stay out of reach.

**The member needs to attest.** Pick **Can manage**. It covers seeing, attesting and clearing, and leaves out the off and on switch. It also allows replacing and deleting comments, even those a colleague saved. Clearing an attestation removes its comment with no way to undo the deletion, regardless of who does the clearing.

**The member needs to turn the page off and on.** This takes a custom role with **Owner access**, or the **Owner** or **Primary owner** role. These members can also see, attest and clear.

**The member should see only some comments.** None of these choices does that. The comments on display are the same for every role, so **Can view** and **Can manage** each reveal all the comments an Owner is shown. That includes comments from other members, comments that predate the member's access, and what the page calls "reasons", which are comments on an accepted risk for an automatic control or an information-only control. Granting either setting grants access to all of them.